**One add-on for a team spread across three apps**

Farid builds internal tooling, and his users are split among the terminal, the Desktop app, and VS Code. He wants interface customizations that appear for everyone without maintaining three versions.

In a Claude Code mod (a plugin with hooks), he should choose render sites, the `e.component` values in a `ui.render` hook, that all three apps draw. These render on Terminal, Desktop, and VS Code:

- `Pane` and `AbovePrompt`
- `UserMessage` and `AssistantMessage`
- `ToolUse`, `ToolResult`, and `ToolGroup`
- `AskUserQuestion` and `Spinner`

Two more reach all three apps with version conditions. `AbovePromptList`, the stack of `AbovePrompt` rows, requires Claude Code v2.1.323 or later. `CommandOutput` also renders everywhere, but VS Code requires v2.1.333 or later of the extension. Before relying on those two, Farid checks which versions his colleagues run.